Loading a Google key file into a Claude Tag Bundle from Python comes down to reading the file as text and sending that string with a scope, a host and a name. In a Claude Enterprise organization, the only kind that the beta Claude Tag API serves, the code looks like this:

```python
from pathlib import Path
import anthropic

client = anthropic.Anthropic()
key_text = Path("service-account-key.json").read_text()

credential = client.beta.organization.claude_tag.bundles.credentials.create(
    "capp_011CZkZjLP1cWxj5EtMmdgbq",
    display_name="Cloud Storage reports",
    allowed_hosts=["storage.googleapis.com"],
    auth={
        "type": "gcp_service_account_key",
        "key": key_text,
        "scope": "https://www.googleapis.com/auth/devstorage.read_only",
    },
)
```

The `capp_` string is the Bundle ID, passed positionally, and `credential.id` holds the ID of what was added. The method doing the work is `client.beta.organization.claude_tag.bundles.credentials.create`.